Code that waits for `content_block_delta` events to learn about a model switch will receive none for it. On a Claude API stream with server-side fallback (beta header `server-side-fallback-2026-07-01`, which retries a refused request on another model), the block announcing the switch opens complete and closes immediately with `content_block_stop`. That block is the `fallback` block, so `from`, `to` and `trigger` have to be taken from its `content_block_start` event. A Python SDK loop over the streamed response `stream` reads it like this:

```python
for event in stream:
    if event.type == "content_block_start":
        block = event.content_block
        if block.type == "fallback":
            print(block.to.model)
```